**A review case in our EFS bucket got replaced by a newer file. Is the previous content recoverable, and for how long?**

Yes, you can still read it. In an Enterprise Frontier Safeguards (EFS) bucket, a review file that is replaced, deleted or expired remains as a noncurrent S3 version for a further `ReviewExpiryDays`, the template parameter that sets review file expiry (default 2555 days). That is what makes a case's earlier versions readable. Review summaries are the exception: their noncurrent versions last at most 3 days.

This also means a plain delete doesn't make a review file disappear. If you need one removed at once, delete all of its versions.